**Decision guide: should Claude Code be managed through the Enterprise Admin Console?**

Anthropic's Enterprise Admin Console, used to manage Claude Desktop, can also manage Claude Code. Four questions show whether it fits a given team.

**Has Anthropic set your organization up on the console?** Console setup for Claude Code, like setup for the Claude for Microsoft 365 add-ins, is in beta and is for organizations that Anthropic has set up on the Enterprise Admin Console. The changelog lists it for IT and admins with the API account type.

**Do developers depend on features that signing in removes?** While a developer is signed in to the organization from Claude Code, four things aren't available: Remote Control, cloud sessions, voice mode, and connectors from their claude.ai account. A team that uses any of these daily should account for that loss.

**Do the computers already carry Claude Code managed settings?** Any existing managed setting makes Claude Code on that computer ignore the console, unless those settings name your organization. Such machines need checking before the console's settings can be expected to apply.

**Must sign-in be enforced?** Enforcement isn't something the console can do for Claude Code. The available method is a settings file on the developer's computer that requires sign-in, and its cost is that Claude Desktop stops on that same computer. For a developer who uses both products on one machine, requiring sign-in this way means giving up Claude Desktop there.